**Q: Whose job is it to answer a Safety Case, ours or the customer's? I tried responding and was blocked with a 403.**

Check who reviews that case. On a platform that offers Enterprise Frontier Safeguards (EFS) to its customers, a customer may review a Safety Case from their own bucket. If that's true for the Safety Case that gave you the 403 error, the response belongs to the customer. Leave it to them, because no response is needed from you.

For example, if a customer holds their own EFS bucket and reviews the Safety Case there, your team can drop the attempt and let that customer respond.